Pods named `node-local-dns` on a kube-dns GKE cluster show that NodeLocal DNSCache is running, which is how new Standard clusters are set up by default. The first command below checks for those pods, and the second prints an address that the chart needs:

```bash
kubectl -n kube-system get pods
kubectl -n kube-system get svc kube-dns-upstream -o jsonpath='{.spec.clusterIP}'
```

For the `cma-sandboxes` Helm chart for Claude Managed Agents (beta), put that address into a top-level setting in `cma-values.yaml`:

```yaml
gke: {dns: nodeLocalCache, kubeDnsUpstreamIP: <address>}
```